Before `/resume` in Claude Desktop can continue a Claude Code session stored on an SSH host, the engine needs a credential for Amazon Bedrock on that host. There are two ways to get one: use a credential kind that works on a remote host, or let a launcher that the host's managed settings name start Claude Code and provide it. Separately, the device mustn't use preinstalled programs, which means leaving `sshHostProgramsPreinstalled` unset or setting it to `false`.